Three conditions have to hold before a Claude Platform on AWS organization can make a permanent change in the Claude Console that no administrator can reverse. The organization has an active private offer for the platform, it has no Zero Data Retention (ZDR) arrangement, and the user is signed in with the Admin role. With those in place, the **HIPAA compliance** card is where the organization enables HIPAA readiness.